**Why a long conversation's trace is missing its system prompt**

A span from the Anthropic Python SDK that shows recent turns but lacks the system prompt and the earliest messages has probably hit the content limit, and `anthropic.content.truncated=true` confirms it. The SDK drops the oldest material first and retains the latest turns, since those are the ones you debug. The limit is 750,000 bytes per span. That is too large for backends with small fields, such as Honeycomb's 64 KB ones, where an `open_telemetry` value like this one fits:

```python
{"traces": {"max_content_bytes": 50_000}}
```

The setting, `traces.max_content_bytes`, belongs to the SDK's beta OpenTelemetry tracing and concerns spans recorded in `content` mode.